**Reading any file through one templated resource**

To serve many files from one Model Context Protocol (MCP) resource, the URI carries a variable. Python's fastmcp takes the template in the decorator and turns the variable into a function parameter, as in this example from the `build-mcp-server` skill of the `mcp-server-dev` plugin:

```python
@mcp.resource("file:///{path}")
def read_file(path: str) -> str:
    return Path(path).read_text()
```

In the TypeScript SDK, the variables arrive as the handler's second argument, written `async (uri, { path }) => ...`. The fixed URI given to `server.registerResource` is replaced by `new ResourceTemplate("file:///{path}", { list: undefined })`, using the `ResourceTemplate` class imported from `@modelcontextprotocol/sdk/server/mcp.js`.